**A boxed gateway notice about the public internet at every start**

Gateway operators may find a boxed notice in their text logs each time the gateway starts, saying never to expose the gateway to the public internet. It replaced an earlier start-up warning in Claude Code 2.1.329, released November 19, 2026. The condition that produces it is an empty `access_control.allow_cidrs` setting, and it repeats at every start while that remains so.